**If I move my Claude Agent SDK agent from Docker to Modal or Kubernetes, do my clients have to call different endpoints?**

Not if you follow the Claude Cookbook recipe "Hosting your agent". Its Python FastAPI server defines one HTTP contract, and the Docker, Modal and Kubernetes tiers all conform to it:

```
GET /health → 200 {"status": "ok"}
POST /sessions/{session_id}/messages → 200 text/event-stream of SDK messages
```

The first route reports that the server is up. The second sends a message to the conversation named by `session_id`, and the reply arrives as a `text/event-stream` of Claude Agent SDK messages. The agent code and container image also stay identical across tiers, and only the operational machinery around the container changes. The server itself has no auth, which is a gateway's job.